The `/draft-offer` output template in Anthropic's HR plugin includes two bulleted parts, Terms and Notes for Hiring Manager:

```markdown
### Terms
- **Start Date**: [Date]
- **Reports To**: [Manager]
- **Location**: [Office / Remote / Hybrid]
- **Employment Type**: [Full-time, Exempt]

### Notes for Hiring Manager
- [Negotiation guidance if needed]
- [Comp band context]
- [Any flags or considerations]
```

Terms records the basic conditions of the job, while the notes give the hiring manager guidance and context about the offer.